**Do I have to look up some special review ID before calling `/v1/compliance/review/items/{item_id}`? I only have the message ID from our logs.**

No separate ID is needed. In the Claude API's beta Compliance API, the `item_id` path parameter of `GET /v1/compliance/review/items/{item_id}` identifies the item, and for a message that is simply the message's own ID, which looks like `msg_...`. You can take it from either of two places: the ID as your client received it, or the ID as a review case lists it. So the value your application logged when it got the message will work, provided that Anthropic flagged that message for your organization to review and your credential can read it.